**Finding people and group members in Confluence Cloud**

To find a Confluence Cloud user by name, write a CQL query (CQL is Confluence's search query language) such as `user.fullname ~ "jane"` and send it as the `cql` parameter of the v1 user search. To see who is in a group, supply the group's ID to the members endpoint; to see which groups exist, call the group list. Anthropic's confluence-api skill, in the claude-tag-plugins repository, documents these three v1 calls as:

```
GET /rest/api/search/user
GET /rest/api/group/{groupId}/membersByGroupId
GET /rest/api/group
```